A reviewer reading Go code that lists and cancels Claude Message Batches (asynchronous groups of Messages API requests) should look for two error checks, each timed differently. A failed listing shows up after iteration finishes, while a failed cancellation shows up immediately as a return value. In the Claude Go SDK, the first check is `iter.Err()` on the iterator from `ListAutoPaging`, and the second is the `err` returned by `Cancel`.

```go
iter := client.Messages.Batches.ListAutoPaging(ctx, anthropic.MessageBatchListParams{Limit: anthropic.Int(20)})
for iter.Next() {
    fmt.Println(iter.Current().ID)
}
if err := iter.Err(); err != nil { // after the loop
    log.Fatal(err)
}

if _, err := client.Messages.Batches.Cancel(ctx, batchID, anthropic.MessageBatchCancelParams{}); err != nil { // at the call
    log.Fatal(err)
}
```